**Which legal plugin skill handles privacy, NDAs or contracts**

Privacy work in Anthropic's Legal Productivity Plugin, such as GDPR and CCPA questions, data subject requests and reviewing a data processing agreement (DPA), falls to the skill called `compliance`. Screening a non-disclosure agreement (NDA), classifying it and recommending where to route it is the job of `nda-triage`. Analyzing a contract against the team's playbook of negotiation positions, classifying how it deviates and generating redlines belongs to `contract-review`.